Building a dashboard of skill downloads, platform engineer Luis wants company skills in one chart and members' own skills in another, with plugin-delivered skills labeled. His first attempt guessed ownership from skill names.

The `claude_skill_downloaded` activity from the Claude Compliance API (`GET /v1/compliance/activities`), which logs a member's explicit download of a skill's files, has optional fields for this:

- `scope`: "organization", "personal" or "unspecified", saying whether the skill is the organization's or a member's own.
- `owner_user_id`: the member who owns the skill, unset for an organization-owned skill.
- `plugin_id`: the plugin that carries the skill, if any.
- `marketplace_id`: that plugin's marketplace, if any.
- `skill_name` and `skill_version`, with the version unset for an unversioned skill.

Luis splits the charts on `scope` and labels entries that have a `plugin_id`. All of these fields are nullable, so his code handles empty values.